A release engineer lines up pull requests in a GitHub merge queue and sees one dropped from it. GitHub asks for required checks again on the queue's own commit, and she wants to know who answered.

With the pull request review crew (`pr-review-crew` in anthropics/claude-quickstarts), the queue job in `review.yml` answers for `review-crew / people`, the check that tracks required approvals. It passes the check on the queue's commit only when the pull request's own people check passed on the same head and was set by the same app. Otherwise it fails the check, so the queue drops the pull request with a reason.

Two cases always fail: a pull request from a fork, and one whose people check does not carry the crew's own title. In observe mode, the default, the queue job sets nothing.